**I assumed the Windsor.ai YouTube plugin for Claude only covers my own channel and only at the channel level. Is that so?**

No on both counts. Windsor.ai for YouTube & Video can work at the level of a single video by showing that video's retention curve. It can also look beyond your own channel by comparing competitor channels. Two conditions apply to the comparison: the competitor YouTube channels must be public, and they must be channels that you follow. The plugin is made by Windsor.ai, is listed in the Claude marketplace, and is read-only.